A terminal value above 80% of enterprise value (EV) is one thing to look for when a discounted cash flow (DCF) model implies a share price that is far too high. The other checks are whether terminal growth stays below the weighted average cost of capital (WACC), whether growth assumptions are realistic, and whether margins are overly optimistic. These four checks appear under the heading "Implied price far too high" in the DCF Model Troubleshooting Guide of the dcf-model skill in Anthropic's anthropics/financial-services repository.